**Q: Sometimes I want a whole briefing on an account and sometimes I just want one quick fact. Does the Common Room account-research skill tell those apart?**

It does. The skill, part of the Common Room plugin for Claude, sorts requests into five interaction patterns:

1. **Full overview** ("Tell me about Datadog"): fetch the full property set and produce a briefing.
2. **Targeted question** ("Who owns the Snowflake account?"): fetch only the relevant properties and answer in 1–3 sentences, not a brief.
3. **Sparse or missing data:** say what Common Room has. No record leads to Prospector, which holds companies outside your workspace, and limited data leads to web search.
4. **Combined reasoning** ("Is Stripe a good fit?"): fetch the data, then reason over it.
5. **Buying committee** ("Who are we missing at acme.io?").